**Reasoning about fresh results versus reusing older reasoning**

An agent on Claude Platform that weighs each tool result before taking its next action is showing interleaved thinking. Whether Claude draws on the thinking blocks of previous turns is a separate matter. Two checks must both pass: the model now in use has to be able to read those blocks, and the system prompt, tools and messages that precede them have to be unchanged. Failing either check means the blocks are not used. This rule is named preserved thinking.